A deliberate history edit is a rewrite of earlier conversation content that a Claude API application makes on purpose, such as a compaction the product relies on or a user-invoked reset that starts a new conversation. For preserved thinking, where replayed `thinking` blocks must match the conversation that produced them, the fix is to replace the edit with its append-only form, which changes nothing already sent. Some edits have no append-only form yet. Those are measured first and then decided on.